**Q: We're setting up Reg Monitor and I'd like to understand delivery. How does the digest get to Slack, and could we get it by email instead?**

Reg Monitor, the Managed Agent template in Anthropic's claude-for-legal repository, is designed so that the agent does not send Slack messages itself. The `digest-writer` worker emits a `handoff_request`, and the orchestrator routes it to a Slack send worker. The channel comes from the **House style → Reg digest** field in the team's regulatory-legal configuration. Set that field before the first scheduled run, or the handoff will dead-letter and the digest won't be delivered. Teams that want the digest by email or in a Confluence page swap the handoff target in the orchestrator allowlist.